To help with debugging, a developer on a dog-walking marketplace's scheduling bot added the current time and a fresh trace number to the top of the instructions sent with every Claude API request. He thinks of those instructions as fixed text and leaves them out of his cost notes.

A cost profile examines this part of the request, the prefix, made up of the system prompt and the tool schemas. It asks two questions of the code. How large is the prefix? And is anything dynamic, such as a timestamp or a request ID, interpolated into it? The search covers the tool schemas as well as the system prompt.

The time and the trace number both go into the profile as findings. Next to them, he records what `cache_read_input_tokens` and `cache_creation_input_tokens` show, since those fields reveal how prompt caching behaves in practice.